Extracting specs, quantities, dates and terms into a consistent shape, then finding what is missing, is always an estimator's opening task in make-to-order manufacturing, because RFQs there follow no standard format. An RFQ amounts to the customer's question "what would this cost, and when could I have it?" The claim that this mechanical, high-volume work currently falls to the department's most expensive person comes from customer-inquiry-intake, a skill in the Claude for Manufacturing plugin built to take on that extraction.